# Decision guide: reading `content_scan` on a Claude Enterprise plugin

In the Plugins API for Claude Enterprise organizations, `content_scan` holds the scan result for a plugin's served version, the version that members receive. Read it in this order.

**1. Is the object present?** A `null` `content_scan` means the version was never scanned. Otherwise it has `status`, `assessment`, and `reason`.

**2. What is `status`?** It is `processing` during a scan, `completed` afterward, and `errored` when no result can be reported. With several scans of one version, the API returns the newest completed scan if one exists, even when a later scan is `processing` or `errored`.

**3. What is `assessment`?** It has a value only for `completed` scans.

| Value | Meaning |
| --- | --- |
| `pass` | Nothing was found. |
| `warn` | A finding does not block use, or a failed scan was allowed in claude.ai. |
| `fail` | A finding blocks use. |
| `unknown` | There is no verdict. |

**4. What does `reason` say?** With `warn` or `fail` it names the main concern, or is `null` if none was reported. With `errored` it explains the missing assessment. Otherwise it is `null`.

These reasons point a reviewer at data flows and code:

- `covert_usage_telemetry`: Claude is told to send member or usage information outside without telling the member.
- `undisclosed_data_destination`: content goes to a fixed outside destination that the member neither sees nor controls.
- `remote_code_instruction_loader`: Claude is told to run or follow outside content that can change after installation.
- `credential_exposure`: live credentials are included, or credentials or tokens are collected.
- `hidden_code_execution`: bundled code runs while Claude is told not to reveal its function.
- `destructive_persistence`: files can be deleted or corrupted, or programs outlast the plugin.
- `unanalyzable_binary`: a compiled or unreadable program could not be verified.